An engineering manager, Adaeze, has heard that an AI reviewer can save what it learns for later. Before approving a project, she wants to watch that happen on a realistic bug.

Example 1 (Basic Memory Usage) in the Claude Cookbook's Python notebook on memory and context management with Claude Sonnet 4.6 gives her that view. It shows Claude storing information for future reference with the memory tool, which keeps files under `/memories`. In Session 1, Claude reviews a multi-threaded web scraper that has a race condition bug, meaning that several threads modify shared lists without synchronization. The notebook loads the sample like this:

```python
with open("memory_demo/sample_code/web_scraper_v1.py", "r") as f:
    code_to_review = f.read()
```

The user message explains that the scraper sometimes returns fewer results than expected, says the count is inconsistent across runs, and asks Claude to find the issue.